**Is updating a memory a PUT or a PATCH?**

*I'm writing HTTP mocks for code that uses the Anthropic Rust SDK's beta memories client, and I assumed updates go out as PATCH.*

Neither verb is used, because the update is a `POST`. On `client.beta().memory_stores().memories()`, three methods share the path `/v1/memory_stores/{memory_store_id}/memories/{memory_id}` and differ by HTTP verb:

| Method | Verb | Awaited type |
| --- | --- | --- |
| `retrieve(MemoryRetrieveParams)` | `GET` | `BetaManagedAgentsMemory` |
| `update(MemoryUpdateParams)` | `POST` | `BetaManagedAgentsMemory` |
| `delete(MemoryDeleteParams)` | `DELETE` | `BetaManagedAgentsDeletedMemory` |

Your mocks for reading and updating should therefore respond with a memory, while the delete mock needs to match the separate `BetaManagedAgentsDeletedMemory` type.